Downloading the output of an Agent Skill in Java requires a file id, which the Anthropic Java SDK passes to the files service:

```java
client.files().download(fileId)
```

Ids of generated files are nested in the non-beta Claude API response. Start at `block.bashCodeExecutionToolResult()` and call the result `r`. Continue with `r.content().bashCodeExecutionResultBlock()`, then take `.content()` and read `.fileId()` from every entry. A second accessor, `block.codeExecutionToolResult()`, should also be checked.